A developer at a small consultancy has found three blog posts that disagree about the URLs for managing to-do items in Zoom. She wants one list that she can trust before she writes any code.

The partner-built Zoom plugin in Anthropic's knowledge-work-plugins GitHub repository includes such a list in `skills/rest-api/references/tasks.md`. That file calls itself the "Authoritative endpoint inventory for Tasks." It makes the claim because it mirrors the official Zoom API Hub OpenAPI document for the Tasks product area. OpenAPI is the machine-readable description of an API, and the file states that its methods and paths are generated from that document's `paths` object. She can take entries such as `GET /tasks/items` from the file, knowing that they are meant to match what Zoom publishes on the API Hub.